**I'm reading a Slack workspace through Anthropic's Terraform provider. My understanding is that I don't have to add the Claude Tag beta header myself. Is that correct?**

Yes. The `anthropic_beta_claude_tag_slack_workspace` data source always sends `experimental-claude-tag-2026-10-21` in the `anthropic-beta` header, so you do not need to list it anywhere.

The data source also has an optional `betas` argument, a list of strings. Whatever you put there is sent in the `anthropic-beta` header in addition to `experimental-claude-tag-2026-10-21` and in addition to the provider's own `betas`. The header therefore combines three things: the value that is always sent, the provider's `betas`, and the data source's `betas`.